Field technicians at an elevator repair company use an in-house iPhone app to talk with a supervisor while they work. Dmitri, who maintains it, keeps hearing the same complaints: sound misbehaves when someone switches to a headset, and it is wrong again after a phone call or a trip to another app.

His app is built on the Zoom Meeting SDK for iOS, and the Zoom plugin in Anthropic's `knowledge-work-plugins` repository addresses this in its "iOS Common Issues" guide. For audio route or interruption issues, the guide recommends two things. The app should handle route changes explicitly, a route change being a switch in where audio plays or is captured. It should also re-sync meeting media state after an interruption or a return from the background.

Dmitri adds explicit handling for the headset switch and a re-sync at both of those moments.